Which stopwatch reading should decide it? The maker of a stargazing app on the Claude API has turned on streaming and is trying different settings for what appears while Claude thinks. Her logs record only how long each request takes to complete, and by that number little has changed.

Streaming and thinking-display changes alter how long a wait feels more than how long it lasts, so completion time is the wrong lead figure. The primary measure is the time until the user first sees anything on screen. Two secondary measures stay next to it: time to first text, meaning when the answer itself begins, and time to finish. They matter because a display setting can make the answer arrive later. She logs all three for each setting and runs her quality eval, as she would for any other latency change.